A Workspace is the boundary for access to Message Batches on Claude Platform. A batch and its results stay isolated in the Workspace where the batch was created. Two kinds of access exist: API requests made in that same Workspace, and users who have permission to view Workspace batches in the Console. Downloading batch results in the Console can also be disabled, either for the whole organization or for individual workspaces.